**Q: I turned on in-app sign-in to our cloud provider for Claude Code through the Enterprise Admin Console. How can I tell whether it worked for a given developer?**

A: Ask the developer to run `/status` in Claude Code. In-app sign-in means that Claude Code signs the developer in to Google Cloud or Microsoft Foundry itself, and `/status` has a row for it. Check **Google Cloud sign-in** if you use in-app Google or Workforce Identity sign-in, and **Microsoft Foundry sign-in** if you use in-app Entra ID sign-in. A working sign-in shows `signed in`.

Neither row appears when the Workforce Identity or Entra ID sign-in flow is `broker` and you haven't allowed browser sign-in in place of the broker. In that case, the developer's own credentials sign model requests.